**What `allow_on_chats_and_sessions: true` means**

`allow_on_chats_and_sessions` (java, php: `allowOnChatsAndSessions`; csharp, go: `AllowOnChatsAndSessions`) tells you whether members can add a given tag to chats and sessions. A value of `true` means that they can. The field is in List Project Tag Keys, a request that takes an Enterprise Admin API key with the `read:project_tags` scope. Chat and session tags are included in Claude Platform's Usage and Cost Analytics API reports (beta header `analytics-usage-cost-2026-08-24`) when a tag grouping or filter uses `claude_apps` in place of `claude_project`.